# Worked example: retrieving a recording resource through Zoom MCP

Suppose a user of the Zoom plugin for Claude, a partner-built plugin in Anthropic's knowledge-work-plugins repository, wants the resources of a cloud recording made in early March 2026. The plugin's `zoom-mcp` skill lays out a workflow that uses two tools on the main Zoom MCP server.

**Step 1: list the recordings.** The tool `recordings_list` has one required parameter, `userId`, which the workflow sets to `"me"`. A `from` and `to` pair gives the date range.

```text
recordings_list
  userId: "me"
  from: "2026-03-01"
  to: "2026-03-06"
```

Besides `from` and `to`, the tool accepts `meeting_id`, `trash`, `trash_type`, `page_size` and `next_page_token`. The token must carry the OAuth scope `cloud_recording:read:list_user_recordings`.

**Step 2: choose a recording target** from the list.

**Step 3: fetch the resource.** Call `get_recording_resource` and give `meetingId`, its only required parameter, the meeting UUID or the recording ID.

```text
get_recording_resource  meetingId: "MEETING_UUID_OR_RECORDING_ID"
```

This second tool runs under a different scope, `cloud_recording:read:content`, so the whole workflow needs both scopes. Its other accepted parameters are `types`, `clip_num`, `play_time`, `raw_passcode` and `encode_passcode`.

**If a call returns `404`:** the skill's error reference describes that code as a possible resource-not-found response from downstream. The listed fix is to discover the target again, using `recordings_list` as in step 1 or the meeting search tool `search_meetings`.